Claude's requests arrive inside a bookstore chain's network, then never make the last hop to the stock checker. The developer isn't sure which machine to troubleshoot from.

The answer is the proxy's pod or container. In an MCP tunnel for Claude Enterprise, the proxy is the component that forwards requests to an internal Model Context Protocol (MCP) server, following a route that names the server's host and port. When its log shows `upstream connection failed` or `DNS lookup failed`, the checks are run from there.

He confirms the route's host and port, tests DNS for that hostname, and reviews any firewall or network policy along the way. On a Helm install with the chart's egress policy on, the server also has to be in the top-level value `networkPolicy.egress.mcpServers`. Research preview tunnels are covered on release 3.0.0 or later.